Shopify Customer Support by Chatway is a plugin listed in the Claude marketplace, under claude.com/marketplace/plugins. Its listing describes it as a way to manage Shopify customer support, live chat and sales inquiries with AI. The plugin has one stated limit: it works with Chatway conversations and has no direct access to live orders. The listing points readers to https://chatway.app for more information.